Four tools give a coding agent its access to Microsoft Dataverse when it works through the plugin offered in the Claude plugin marketplace. One is a server, the official Dataverse MCP server. Another is a development kit, the Python SDK. The remaining two are command-line interfaces, the Dataverse CLI and the PAC CLI. The plugin that builds on this set of four is named Microsoft Dataverse.